**Claude Managed Agents and the advisor tool in the Anthropic TypeScript SDK**

Claude Managed Agents became supported in the Anthropic TypeScript SDK (`anthropic-sdk-typescript`) with version 0.86.0, released on 2026-04-08. The advisor tool arrived one day later, in version 0.87.0 on 2026-04-09, and it was added as a beta feature. These were two separate releases, so version 0.86.0 carried Managed Agents support but came before the advisor tool addition.